How many distinct people attended a Zoom meeting, and for how long? The Zoom plugin's "Usage Reporting & Analytics" guide answers the first part by collecting each participant's `user_email`, or `name` as a fallback, into a Set and reading its size. It answers the second by computing attendance in minutes as `leave_time` minus `join_time`, where `join` and `leave` below are `Date` objects made from those fields:

```javascript
new Set(participants.map(p => p.user_email || p.name))
```

```javascript
(leave - join) / 1000 / 60
```

Both expressions appear in the function `calculateMeetingMetrics`.